Claude Sonnet 4.5 was the Anthropic model that Shopify's Sidekick assistant used at the time of Anthropic's Shopify case study. Sidekick, an AI-enabled commerce assistant for Shopify merchants, relied on Claude Sonnet 4.5 to orchestrate complex reasoning chains that would typically require technical expertise. The case study describes Sidekick as running Claude on Google Cloud.